A managing director hears that a manufacturer's board may be open to a sale. She has only the company's name and a rough sense of its situation, and she wants peer and prior-deal data gathered without spelling out each step for someone.

Within the Pitch Agent plugin on the Claude marketplace, the component named `pitch-agent` is built around those two inputs. The plugin's listing describes it as an end-to-end investment banking pitch agent. It takes a target company and a strategic situation, and the listing's own example of a situation is "exploring strategic alternatives". From there, according to the listing, it autonomously pulls comps (comparable companies) and precedents (earlier transactions) from market data. She would supply the manufacturer as the target and state the situation in a phrase like the listing's example.